**Q: Our agent mixes quick fixes with long refactors. Under the suggested coding prompt for Claude's advisor tool, how often does each get reviewed, and does saving come before or after the last review?**

Saving comes before. The suggested timing block for the advisor tool (`advisor_20260301`, beta) has the executor model write the file, save the result or commit the change ahead of its completion call. The call takes time, and if the session ends during it, only a durable result survives.

Tasks longer than a few steps get at least one call before committing to an approach and one before declaring done. Short reactive tasks, where the tool output just read dictates the next action, need no repeated calls, since the first call adds most of the value.